**Q: When Anthropic ships something new on the Claude API, how long do I wait if I access Claude through AWS?**

That depends on which AWS offering you use. On Claude Platform on AWS, which Anthropic operates, features typically become available the same day as on the Claude API. "Typically" is the operative word, since some feature limitations apply.

Amazon Bedrock works on its own timeline. Both of its endpoints, `bedrock-mantle` and `bedrock-runtime`, follow the Amazon Bedrock release schedule. If early access to new Claude API features is a priority and you want AWS billing and authentication, Claude Platform on AWS is the closer fit.